**Q: Do I send my retrieved doc as one message and the user's question as a second one? A Go example would really help.**

One user message can hold both. For retrieval-augmented generation (RAG) with citations on the Claude API, the Anthropic Go SDK pattern passes two content blocks to `anthropic.NewUserMessage`: first the `search_result` block with your retrieved text, then the question as a text block.

```go
anthropic.NewUserMessage(
    anthropic.ContentBlockParamUnion{OfSearchResult: &anthropic.SearchResultBlockParam{
        Source:    "https://docs.example.com/auth",
        Title:     "Authentication",
        Content:   []anthropic.TextBlockParam{{Text: "Send the API key in the Authorization header."}},
        Citations: anthropic.CitationsConfigParam{Enabled: anthropic.Bool(true)},
    }},
    anthropic.NewTextBlock("How do I authenticate?"),
)
```

Place the result in the `Messages` slice of `anthropic.MessageNewParams` and call `client.Messages.New`. The block enables citations, and any text Claude cites from the "Authentication" passage comes back on the `Citations` field of each response `TextBlock`.